A warehouse operations lead remembers that his whole team filled out personality questionnaires a while back. The results were interesting for an afternoon, and then nobody opened them again. He wonders whether they could help at the moment a difficult conversation comes up.

If those results are in a Cloverleaf account, the Cloverleaf plugin for Claude puts them to work. Cloverleaf takes the personality and strengths assessments that a team has already completed and turns them into coaching that can be used in the moment, inside Claude. The assessments it names include DISC, 16 Types, Enneagram and Motivating Values. The lead connects his Cloverleaf account to Claude and asks about the people he works with, and the guidance draws on the assessments his team already took.